The `request-id` header was the existing place where the Claude API supplied a request ID. On August 19, 2025, Anthropic added a second location for errors by including the request ID directly in the error response body. The header stayed in place, so after the change a failed call carried its ID both in the body and in `request-id`.